A junior developer, Aisha, wrote a function that cancels pending invitations for her school's organization. It has two branches, one for success and one for the single error code she saw listed, and it treats every other outcome as impossible.

That design leaves a gap. The Claude API's Delete Invite endpoint (`DELETE /v1/organizations/invites/{invite_id}`) does have one specific error, `sandbox_egress_restricted`, which arrives with HTTP status 403 as the value of `error.details.error_code` in the response body. It is not the only failure, though. Like any method of the Claude API, Delete Invite can also return the API's general HTTP errors.

Aisha adds a third branch that catches any other failed response and reports its status and body, so a general HTTP error is never mistaken for a deleted invite.